**Q: What can I do with memory versions in the Claude Platform's beta Bedrock API, and where do those endpoints live?**

The beta Bedrock API has three operations on memory versions: list them, retrieve one and redact one. Their paths hang directly off the memory store, under `memory_versions`, and identify a version by `{memory_version_id}`.

```
GET  /anthropic/v1/memory_stores/{memory_store_id}/memory_versions
GET  /anthropic/v1/memory_stores/{memory_store_id}/memory_versions/{memory_version_id}
POST /anthropic/v1/memory_stores/{memory_store_id}/memory_versions/{memory_version_id}/redact
```

List Memory Versions and Retrieve a Memory Version are the two `GET` calls. Redact a Memory Version is a `POST` to the `redact` sub-path of a specific version. None of the three paths contains a `{memory_id}` segment.